**A scrubbing function that isn't needed**

For its customer support chat, an electronics retailer reaches Claude through the Claude API and fails over to Amazon Bedrock, sometimes landing on a different model than the usual `claude-sonnet-5-6`. A developer wrote a function that strips or rewrites the reasoning parts of the history before each handoff, fearing errors and wasted charges.

The function can go. Those parts are thinking blocks, the record of the work Claude does before answering, and they can be sent to another model or platform. They should be sent unchanged. If the receiving model can't read a block, the API drops that block and doesn't bill it.

One consequence to plan for: not every switch keeps the reasoning, because a dropped block isn't available to the new model. The "Switch models and back" guidance lists which switches preserve it.